**To estimate a turn's size beforehand, can I pass my `thread` parameter to token counting and let the server add up the stored history?**

That won't work: a token counting request containing `thread` returns a 400 error. Message threads, the Claude API beta that stores a conversation server-side under the `message-threads-2026-08-12` header, aren't supported there. Submit the full conversation for counting, together with `system` and `tools`, and leave `thread` out.

Message Batches are unsupported as well, though the failure shows up in a different place. A batch request item that includes `thread` ends with an `invalid_request_error` in the batch results. If the same code builds requests for live turns, counting and batches, make sure it adds `thread` only to the live ones.